`sanitize_downstream_path`, in `gateway/main.py` of the Claude Tag gateway sample, holds a rejection list of characters not allowed in proxied paths, and `":"` is on it. A deployment can remove `":"` from that list if a proxied service legitimately uses colons in its paths, as some APIs do with `resource:action` method names. The cost is accepting the traversal risk on any upstream that strips a colon suffix. The check should be loosened only when no such server can sit behind the gateway.